**Claude's output ends mid-file and my agent treats the attempt as failed. Where do I look?**

Check the stop reason on those responses. If attempts end with `stop_reason: max_tokens`, they hit the output cap that you set through `max_tokens`. Raise `max_tokens` to 64,000. In Anthropic's internal, directional tests, only 7 of about 18,000 turns ran longer than that, so the value covered nearly every turn. The higher cap didn't make the work more expensive either: cost per solved task did not rise. After the change, count how often that stop reason still appears, and confirm cost per solved task on your own workload.